**If Claude Code's critical-path check doesn't catch a dangerous delete, does something else stop it?**

Not automatically. The critical-path check looks at `rm` and `rmdir` commands aimed at protected directories such as the root, your home directory or your working directory. When the check misses a command, Claude Code handles it like any other Bash command, so whatever approves Bash commands in your session may let it through without a prompt. An allow rule can do that, and so can `bypassPermissions` mode and the sandbox's auto-allow mode.

There is a second gap. The check applies to `rm` and `rmdir`, which means a different command that gets approved can still delete those same directories.